**How much of my reference photo should I describe in a Nano Banana 2 prompt when I only want one thing changed?**

Very little. The QuickDesign skill in anthropics/claude-plugins-community says that verbose re-description of unchanged details fights the reference image in Nano Banana 2, and it notes that the same principle applies to Seedance, the video model used later in the pipeline. The prompt should name the change in action, state or setting, and leave out the details that stay the same. The skill's example is "Same person, same outfit, same setting — now without the crystal in mouth", which it says works better than re-painting everything in words.